**We're in GCC High. Does the Claude add-in manifest URL change, and can I fix it later if I pick wrong?**

Yes, it changes. For Claude for Microsoft 365 in Claude for Government (early access), add `?officecdn=gcch` to the end of the manifest address:

```text
https://<claude-for-government-host>/office/manifest-fedstart.xml?officecdn=gcch
```

DoD tenants add `?officecdn=dod` instead, and GCC tenants can add `?officecdn=gcc`. Choose the cloud before your first deployment, because switching later takes a full redeployment: remove the add-in in the Microsoft 365 admin center, download the manifest again with the new parameter, and deploy the new file.